**Filling in a dependency review form**

Before automating how it handles Anthropic's notices about flagged messages, a warehouse-inventory software team must record the maturity and reach of each interface it depends on. Its apps call the Messages API with Claude Haiku 5.5 for quick lookups and Claude Opus 5.6 for planning.

The interface is the Safety Cases API, part of the Compliance API, which lets a team's own tools find each Safety Case, read its flagged messages, and respond. For status, the team should write "beta": that holds for the Messages API on all models, so both of its models get the same entry. For platforms, list three: the Claude API, Claude Platform on AWS, and Claude Models on Google Cloud (Anthropic managed).

Read limits differ among the platforms. On the AWS and Google Cloud offerings, for example, an organization can send 40 message reads per minute.